Ask Aya, the National Domestic Workers Alliance (NDWA) support tool, routes queries, evaluations, and monitoring across Claude Opus, Sonnet, and Haiku depending on the complexity of the question. This keeps the architecture model-agnostic while managing cost. Beyond privacy, the NDWA team evaluated each candidate model provider continuously on three further points: accuracy, a tone that sounds like NDWA's own organizers, and cultural fluency across English and Spanish.